For an organization's single-day activity summaries, the Anthropic Rust SDK returns `Page<BetaAnalyticsSingleDayActivitySummary>`. The request behind that value is a `GET` to `/v1/organizations/analytics/summaries`. Rust code makes it by passing a `SummaryListParams` value to the beta method `list` on the `summaries()` resource and awaiting the result, starting from `client`, the SDK client.

```rust
// summary_params: SummaryListParams
client
    .beta()
    .organization()
    .analytics()
    .summaries()
    .list(summary_params)
    .await
```